**Stray log lines from a closed job**

Your worker reported a build as complete, you passed that outcome to Claude through the Claude Messages API, and a moment later a cleanup step prints two more lines. Those lines get dropped. Async tools let a call accept additional results while it is running, and this one no longer is. In practice, record which calls have ended and ignore whatever their jobs emit next, because nothing may be sent for a call after its final result.